One team may run a PHP backend and a Go worker that both choose sandbox locations for files in Claude Managed Agents (beta) sessions. They set the same parameter, yet they spell it differently. The PHP code, like Java code, uses `mountPath` with a lowercase first letter. The Go code, like C# code, capitalizes it as `MountPath`. Both are language-specific forms of the parameter whose default spelling is `mount_path`.